**A colleague told me the Admin API ships with the default `anthropic` crate, so there's nothing to set up in our Rust project. True?**

Not quite. In the Anthropic Rust SDK, support for the Admin API is one of the optional parts, and you add it by turning on a Cargo feature named `admin`. A Cargo feature is a switch that includes an optional part of a crate. The command is:

```bash
cargo add anthropic --features admin
```

It is the same `anthropic` crate that you use to send messages to Claude, so there is no second package to find; the feature is what adds the Admin API to it. Keep in mind that the Rust SDK is in beta and that minor releases before 1.0 can include breaking changes.